Three rounds is the most that one Claude Code plugin will spend applying remediation guidance and re-scanning after vulnerabilities are found. The loop runs until the code is clean, within that cap of three repetitions. This behaviour belongs to Aikido Security, the security scanning plugin powered by the Aikido MCP server.